**Case study: a client's API key in a contractor's sandbox**

A contractor runs a report-building agent on Claude Managed Agents (beta, header `managed-agents-2026-04-01`). The session's organization is the contractor's. Code in the `limited` cloud sandbox uses an API key that a client supplied, so every call it makes carries a key from another organization. The contractor traces what each step returns once the errors reach the sandbox, which happens in stages from December 14, 2026.

1. **Download the client's spreadsheet.** File upload and download requests return 404. The code suggests a missing file, but here the key's owner is the cause. Other Files API requests return 403.
2. **Summarize the data with a Messages API request.** The result is 403. Switching to the Message Batches API, or querying the Models API, gives the same result.
3. **Look up one of the client's agents.** Reading an agent, session, environment or deployment returns 403.
4. **Read the client's stored notes.** Requests that read memory stores, memories or memory versions return 403, and so do requests that read or archive vaults or vault credentials.
5. **Trigger the client's Claude Code routine.** The routine's token counts as the key. It belongs to the client's organization, so the request returns 403, even if the contractor trusts that organization.

A teammate proposes asking the client for a different kind of credential. That doesn't change the outcome: a Claude API access token fails in the same cases as an API key, and other Claude credentials from another organization fail on every restricted call. The contractor moves all five steps out of the sandbox while they still work.